To recover the events missed while a Claude Managed Agents connection was down, order matters. In the TypeScript SDK, first call `client.beta.sessions.events.stream(session.id)` so that new events start buffering on the server. Next, iterate `client.beta.sessions.events.list(session.id)` to read the whole history, recording the IDs you handle in a set such as `seenEventIds`. Only then consume the live stream, handling an event only when its ID isn't in the set yet. This sequence is the lossless stream reconnect pattern.